Everything at a translation agency is deployed through Argo CD, including the stack that connects Claude to its glossary server. One cluster is being retired, and the runbook in hand was written for Helm.

Removing an Argo CD-managed install of a Claude Enterprise MCP tunnel follows the Helm instructions with a few changes. Turn off automated sync first. Then scale down and wait, without `helm uninstall` or the `&&` before it, using the install's own cluster context and name:

```bash
kubectl -n mcp-tunnel scale deployment/mcp-tunnel --replicas=0
kubectl -n mcp-tunnel wait --for=delete pod --timeout=330s \
  -l app.kubernetes.io/instance=mcp-tunnel,app.kubernetes.io/component=gateway
```

When the pods are gone, delete this install's Application. In the later cleanup check, renewal pods may stay on Argo CD, and that is expected. If an object stays, remove its `argocd.argoproj.io/hook-finalizer` finalizer, for example with `kubectl edit`.